Someone scripting calls to Claude on Amazon Bedrock from a terminal should first decide which endpoint the script targets. With `bedrock-mantle` (Claude in Amazon Bedrock, the Messages API), the tools to use are cURL or the SDK, for example `AnthropicBedrockMantle` in Python. With `bedrock-runtime`, the endpoint of the `InvokeModel` and `Converse` APIs, a further tool works. That tool, which doesn't sign requests for `bedrock-mantle`, is the `ant` CLI.